The `org:admin` scope on a Claude API token does not override the roles of a service account, the named workload identity that federation rules target. A token with this scope can do only what the service account's roles allow. The org-level role is recorded in `organization_role`, as `admin` or `developer`. Workload identity federation rules that grant `org:admin` are managed in the Console.